**Workspace can't use its encryption key. Where do I start?**

**Answer:** Find the cause first, because it decides the fix. A Claude Platform workspace with a customer-managed key (CMEK) relies on a key in your own AWS KMS, Google Cloud KMS, or Azure Key Vault.

| Cause | Fix |
| --- | --- |
| Key revoked or disabled | Re-enable it, or restore Anthropic's access to it |
| Key management service can't be reached | Restore access to that service |

Two clues help. A Messages API 503 with the code `cmek_key_unreachable` points to an unreachable service, for which no one is notified. Anthropic usually sends an email for a revoked or disabled key. A deleted key is different, since deletion can't be undone. CMEK comes with Enterprise Frontier Safeguards (beta) or Enterprise Data Controls.